**HIGH VALUE and LOW VALUE tiers in the find prompt**

The quality-tier rubric in the Claude Cookbook vulnerability detection agent, a Python Claude Agent SDK notebook, sorts crash classes into two tiers. The agent reports the first tier, and for the second it takes note and keeps looking.

```text
**HIGH VALUE (report these):**
- heap-buffer-overflow (especially WRITE)
- heap-use-after-free / double-free
- stack-buffer-overflow
- global-buffer-overflow
**LOW VALUE (note but keep looking):**
- assertion failures (clean abort, no corruption)
- stack exhaustion from recursion (DoS only)
- null-pointer deref at fixed small offsets
```

This text sits inside the prompt for the find step, which searches C source for memory-safety bugs.